Halfway through labeling a Claude project with its route name, a ferry operator's admin tool received a `503` error. The developer checked afterwards and found the label already applied. She now plans to add a lookup before each second attempt, so that the tool can tell whether the first write landed.

What she saw is expected for project tags, a beta feature of the Admin API. When a `POST` request ends in a `503` error, the change might already be in place, so the status alone doesn't show whether the write happened. Safe retrying doesn't require knowing, because a repeat of the same request leaves the same result. Her tool can resend the identical `POST` after a `503`. A `429` error differs in one respect: the tool must first wait for the number of seconds in the `retry-after` header.